Before setting up his first voice agent, a freelance developer wonders which language model other builders on the same platform tend to pick. For Hume AI's EVI, a voice-to-voice AI platform, Anthropic's case study has the figure. It reports that developers created hundreds of thousands of custom EVI configurations, and that Claude models were the most popular choice. Claude models made up 36% of all specified AI model selections. The percentage counts selections where a model was specified, and it covers Claude models as a group. The case study's headline metrics add that this share was higher than that of any external LLM integrated with Hume's speech-language foundation model.